**What to put on the projector in a pK-12 AI Fluency workshop**

Facilitators who want slides for an AI Fluency session with pK-12 educators have a complete set available. The whole workshop already exists in slide-by-slide form and can be projected as it is. In Claude Academy's AI Fluency for pK-12 Train the Trainer kit, this piece is called the deck.